A knitting-pattern app's helper loop has two branches, "tool call" and "done", and the developer suspects some endings are mishandled.

The Python subagent loop in Claude Platform's orchestration mode example is a fuller template. It records the assistant turn first, then branches on `stop_reason`:

```python
messages.append({"role": "assistant", "content": response.content})
if response.stop_reason == "pause_turn":
    continue
if response.stop_reason != "tool_use":
    text = "".join(
        block.text for block in response.content if block.type == "text"
    )
    if response.stop_reason == "max_tokens":
        text += "\n\n(warning: subagent response was truncated at max_tokens)"
    return text
```

Since the append comes first, a `pause_turn` leads to a new request whose history already includes the paused content. On `tool_use`, execution continues past this code to run the tools. Any other stop reason ends the subagent with its text blocks joined, and a `max_tokens` stop adds the truncation warning.